**Running what Claude asked for and packaging the output**

Claude's request for a tool gives your code three things: the tool to run (`block.name`), the inputs to pass (`block.input`) and an identifier for the request (`block.id`). They arrive on blocks in `response.content` where `block.type == "tool_use"`, on Claude API responses whose stop reason is `tool_use`. Every such block gets executed by the developer's code, and its output goes into a dictionary carrying the same identifier. That dictionary is the `tool_result` block, shown here in Python with a developer-written `run_tool` function:

```python
tool_results = [
    {
        "type": "tool_result",
        "tool_use_id": block.id,
        "content": run_tool(block.name, block.input),
    }
    for block in response.content
    if block.type == "tool_use"
]
```